Rogo is a Claude-powered finance research platform, and building presentations is one of the capabilities named in its Claude Marketplace listing. The materials it creates include pitch books, investment committee memos, CIMs (confidential information memoranda), valuation packs and industry overviews. The listing does not close the list there, adding "other client-ready materials" to these named document types.